Enterprise Frontier Safeguards (EFS) is Anthropic's beta Zero Data Retention offering, in which Anthropic doesn't retain prompts and responses and Sealed Safety Data goes to customer-owned storage. A workspace that uses Anthropic-managed storage is therefore not on EFS. The reason is that Anthropic stores encrypted copies of such a workspace's prompts and responses.